**Security options for Claude Code and Agent SDK deployments**

Securing Claude Code or the Agent SDK is a range of choices rather than one fixed setup. At one end are Claude Code's built-in security features. At the other are hardened production architectures that use isolation, credential management, and network controls. Not every deployment needs maximum security, so operators choose what fits their situation: a developer running Claude Code on a laptop has different requirements than a company processing customer data in a multi-tenant environment.